**Walkthrough: What Claude Does When a Spring.new User Asks for an App**

Spring.new automates application development for business users who write their requests in natural language. Behind the platform is Claude running on Google Cloud's Vertex AI. Anthropic's customer story, which does not specify a Claude model version, describes five ways the platform uses Claude's agentic capabilities.

1. **Context Analysis.** Claude examines the user's prompt and gathers context from integrated sources such as Google Sheets.
2. **Architecture Planning.** Claude creates a detailed blueprint that includes component flowcharts and data flows.
3. **Multi-Integration Development.** The application is connected to existing business systems. Spring.new offers 200+ integrations, among them CRMs and project management platforms.
4. **Iterative Enhancement.** The user asks for changes in natural language, and Claude keeps the application functional as it is refined.
5. **Error Resolution.** When the application has errors, Claude identifies and fixes them automatically.

Throughout this process Claude works autonomously, according to the customer story, whether it is gathering data, examining files or building components based on what the user needs.

The user can still see what is happening. Spring.new's platform includes transparency features that show each development step, and the story says these features build user confidence. It also calls this visibility crucial for enterprise adoption, because it lets organizations maintain their security standards while giving business users the ability to build tools themselves.